**Claude Desktop on 3P is rejecting our identity provider's sign-in callback because of its referrer. How do I find out which host it dislikes, and how do I allow it?**

Check the app log. When the app rejects the sign-in callback over its referrer, the log names the rejected host. Add that hostname to `additionalRedirectReferrerHosts`, a string attribute of `inferenceIdpOidc`, the OpenID Connect identity provider object available since version 2.7032.0.

The attribute lists hostnames that are accepted as the referrer of the sign-in callback in addition to the authorization URL's host. If you need more than one, separate the hostnames with spaces.